**How repository skills reach an agent in Claude Managed Agents**

Claude Managed Agents (beta, header `managed-agents-2026-04-01`) can give an agent skills that are stored in a code base. A skill is a directory holding a `SKILL.md` file and any supporting files, and it supplies workflows, context and best practices for a particular domain.

The mechanism begins with a mount. When a session is created with a `github_repository` resource, the platform scans the `.claude/skills` directory at the root of that repository as the session starts. Every skill the scan finds is made available to the agent. There is no upload to the workspace, and no entry is needed in the agent's `skills` array.

For each discovered skill, the agent is handed three items: the skill's name, its description, and the path where it sits in the sandbox. When a task matches a skill, the agent opens that skill's `SKILL.md` and reads it, along with whatever scripts and resources are shipped with the skill.

Discovery depends on one tool. The `read` tool belongs to the agent toolset and is on by default. If it has been turned off for an agent, that agent loads no repository skills, even when the repository is mounted and laid out correctly.

Authors have no second format to learn. A `SKILL.md` committed to GitHub is written in the same format as the `SKILL.md` of a custom skill uploaded to a workspace, so the same authoring guidance covers both routes.